The open-source standard behind servers that connect Claude to an API is called the Model Context Protocol. Its name is shortened to MCP, so a server that follows the standard is known as an MCP server. Developers who want Claude to use an API in chat, in Claude Code, or in an app built with the Claude API can build one of these servers.